**Write first, report second: prompting a worker for previews**

For a subagent's answer to stream live in Claude Managed Agents (beta), its prompt needs to impose an order. An instruction might read: "Write your full answer as a normal message in this thread, then report it to the coordinator." Without the first step, a worker that merely reports back gives the client no deltas at all, however correct the `event_deltas[]` opt-in and the thread id are. The cause is the delivery path: the report to the coordinator travels as `agent.thread_message_sent`, an event that has no previews.